**`reason: null` and the route around it**

In Claude Platform's Plugins API, `reason: null` on an `errored` content scan means that a compliance configuration, such as customer-managed encryption keys or zero data retention, prevented the scan of that plugin version.

```json
{"status": "errored", "reason": null}
```

No new scan can run for as long as the configuration is in place. During that time, store a new version: it is not scanned, and it reads `content_scan: null`. After the configuration is gone, get a new scan.